Camille edits lesson plans drafted by an agent and wants to know why a draft was sent back, which round it was on, and how many tokens the grading used. Her developer has been comparing drafts by hand to guess.

In Claude Managed Agents on Amazon Bedrock (beta header `managed-agents-2026-04-01`), the `span.outcome_evaluation_end` event that completes each evaluation cycle holds those answers:

- `explanation` is a human-readable reason; for a `needs_revision` verdict it describes which criteria failed and why.
- `iteration` is the 0-indexed revision cycle, so the first round is 0.
- `outcome_id` is the `outc_` ID of the outcome being evaluated.
- `outcome_evaluation_start_id` points to the matching `span.outcome_evaluation_start` event.
- `usage` sums token usage across all grader model requests in the cycle.

The developer can show these fields next to each draft.